**Study Plan: Learning Claude Cowork When Your Work Lives in Web Apps and Office**

Suppose most of your day is split between browser-based tools and Office documents. Two extensions of Claude Cowork, Claude's working session for delegated multi-step tasks, address those places. With Claude in Chrome, Claude can drive web apps. With Claude for Microsoft 365, you work with Claude inside Word, Excel, PowerPoint, and Outlook through a Claude add-in for each. The Claude Academy course "Introduction to Claude Cowork" covers both.

**Confirm the prerequisites**

- Your Claude plan must be a paid one, which means Pro, Max, Team, or Enterprise.
- You need the Claude desktop app for the lessons that act on folders on your computer.
- You should be at ease with everyday desktop apps. Coding and command-line experience are not needed.

**Budget the time**

Allow 2.5 hours. The course contains 1 quiz.

**Work through the four parts**

1. Start with "Meet Claude Cowork" (4 lessons) for setup and a first end-to-end task.
2. Continue to "Make Claude Cowork yours" (4 lessons) for global instructions, projects, skills, and plugins.
3. Pay closest attention to "Use Claude wherever you work" (2 lessons). This is the part on Claude in Chrome and the add-ins for Word, Excel, PowerPoint, and Outlook.
4. Finish with "Sharing and safety in Claude Cowork" (4 lessons), which covers reviewing plans and outputs, validating skills, and sharing plugins and workflows with a team.